At an architecture firm, staff use Claude Code while automated jobs summarize project files overnight. The IT developer wants a monthly leaderboard of whoever or whatever called Claude most often.

The `actor` dimension of the Usage and Cost Analytics API (beta) names the identity a request is attributed to: a user, a service account, a federated cloud identity, or the API key itself. Group by it and rank by request count with the Python SDK:

```python
client = anthropic.Anthropic()

rows = client.beta.organization.analytics.usage.list(
    starting_at="2026-09-01T00:00:00Z",
    ending_at="2026-10-01T00:00:00Z",
    group_by=["actor"],
    order_by="requests",
    limit=25,
)

for row in rows:
    print(f"{row.group.actor}: {row.usage.requests}")
```

The busiest actor comes first. `limit=25` sets only the page size, because the SDK fetches further pages as the loop continues, so a top-25 list has to stop after 25 rows. Usage that can't be attributed shows `actor: null`.